**I'm assessing Claude's code execution and file creation for our organization. What technical safeguards has Anthropic built in?**

Anthropic limits task duration and how long a single sandbox container can be used, to avoid loops of malicious activity. Sandboxes are isolated, so no environment is ever shared between users. Network, container and storage resources are intentionally limited. A prompt injection classifier looks for malicious prompt manipulation and stops execution if it detects any. Anthropic has also red-teamed and security-tested the feature, and runs a continuous process for both. It still encourages organizations to evaluate these protections against their own specific security requirements when deciding whether to enable the feature.